An engineering manager wants Claude's alert diagnoses laid out differently and wants a stricter cutoff for what counts as serious. Her first instinct is to add both to the message that schedules Claude's work in the channel.

Anthropic's oncall-kit, a reference kit for running an incident channel with Claude, asks her to stop there. Its scheduled instructions, called routines, are thin on purpose: they decide when and where work runs. How the work is done is decided by the skills (markdown instruction files that each describe one job) and by `ONCALL.md`. A threshold or a format is policy, and `templates/routines.md` says: "PR it into the repo instead."

So she splits her changes by kind. Moving a job to another hour or channel means editing the routine in the channel. The new cutoff and the new layout go into a pull request against the repo.